# How to move Claude Desktop data to a new computer (Claude for Government)

Claude Desktop connected to Claude for Government can export your data to a zip file, which you then import on another computer.

**Check three requirements first**

- Your organization allows the move. When it does, **Settings > Import & export** shows an **Export…** button.
- Both computers run Claude Desktop 6.6395.0 or later on the same operating system: macOS, Windows, or Linux.
- You are signed in to the same tenant on both. A tenant is your agency's Claude for Government deployment.

**On the old computer**

1. Open the account menu, select **Settings**, and go to **Import & export**.
2. Select **Export**, then **Export** again in the dialog, and choose where to save the zip file.
3. Read the last screen, which lists anything the export skipped.

The zip file is not encrypted. Keep it private and carry it to the new computer only in a way your organization allows.

**On the new computer**

1. If you use Code, copy the folders you work in to the same place on this computer. Open each one in Code and select **Trust workspace** before you import.
2. In **Settings > Import & export**, select **Import**, then **Choose file**.
3. Pick the zip file, select **Continue**, then **Import**.
4. Claude Desktop asks whether the file is your own export. Select **Import as my own** if you made the file yourself.
5. Select **Done** when the dialog reports what came over.

**Afterward**

The move is a copy, not a sync. Your data remains on the old computer, so hold on to that machine until the move is finished. Delete every copy of the zip file once you no longer need it.